The cancellation reason, the optional `reason` string in a `notifications/cancelled` message, is something that MCP clients and MCP servers both SHOULD log for debugging, under the Model Context Protocol (MCP) 2026-07-28 specification. An example value is `"User requested cancellation"`. A related recommendation applies to the interface that people see: application UIs SHOULD indicate when cancellation is requested.